**`include_inherited` on List Slack Workspaces**

Calling List Slack Workspaces with `include_inherited` set to `true` is how to check what a Slack channel will inherit once it is removed from Claude Tag. The parameter is `includeInherited` in the Java and PHP SDKs and `IncludeInherited` in C# and Go. Run the check before removal whenever Claude must stay off. If the channel's workspace shows `enabled` as `true`, removal would turn Claude back on, so keep the channel. The call belongs to the Claude Tag API, in beta for Claude Enterprise organizations.